The Data and Safety Monitoring Board (DSMB) in the example text for Section 10.1.6 of the FDA/NIH clinical protocol template, included in Anthropic's clinical-trial-protocol skill, directs safety oversight and is made up of individuals with appropriate expertise, which the writer lists. Members should be independent from study conduct and free of conflict of interest, or measures should be in place to minimize perceived conflict of interest. The board meets at least semiannually to assess safety and efficacy data on each arm of the study.